**Self-hosted Claude Managed Agents: the APIs**

Self-hosted Claude Managed Agents uses the same core APIs as the hosted Managed Agents service. In the hosted service Anthropic runs the infrastructure on the Claude Platform; in the self-hosted version, announced in private beta on November 12, 2026, the customer runs it in its own cloud or on-premise. Developers build agents with those same core APIs in either case, according to Anthropic.